A transcript viewer for an agent on the Claude Messages API has to choose between printing an advisor model's guidance and showing a placeholder for encrypted data. In the beta advisor tool (header `advisor-tool-2026-03-01`), where the executor model consults the advisor, that choice comes from one field. The format follows the advisor model, so a conversation that moves from Claude Opus 4.8 (plaintext) to Claude Opus 5.6 (encrypted) needs both branches. Read `content.type` on the `advisor_tool_result` block: print for `advisor_result`, use the placeholder for `advisor_redacted_result`.